"No client data in the repo" is the first design rule in the CONTRIBUTING.md of Claude for Financial Advisors, Anthropic's plugin for financial advisors. It requires that demo material be clearly fictional. Real statements, holdings, names and account numbers are never to be pasted into the repository, and the rule holds even when they have been redacted.